Claude Platform OAuth (beta) uses its own variation of the `private_key_jwt` method from RFC 7523 to authenticate apps. The credential is a client assertion, which is a signed JWT. What sets this variation apart is the signer: the app's identity provider both issues the JWT and signs it, and the app does neither. On receipt, `auth.claude.com` compares the assertion with two things, the keys registered for that issuer and the settings of the app.